Benedikt developed and tested his research plugin entirely in Claude Code's terminal. Now he wants analysts who work on claude.ai and in Cowork to use it, and he is writing a description that promises everything the plugin does for him.

Before submitting to Anthropic's directory, the catalog where claude.ai and Cowork users add plugins and connectors, he should find out which parts will actually work for that audience. The component support table on claude.com shows which of a plugin's components load outside Claude Code, on claude.ai and in Cowork.

Benedikt compares each component in his plugin against that table. This check belongs just before the final step, which is opening the developer portal at claude.ai/directory/manage and following the "Submit a plugin" guide on claude.com.